Rosa, an IT administrator at a design school, unpacks an Artifact's archive and counts fewer files than its author says it has. The request succeeded and the archive opened without complaint.

The Compliance API's Download Code Artifact Content endpoint, called with `multi_file_format=zip`, can leave some of a version's files out of the ZIP archive, or even all of them, and still respond with `200`. The status therefore says nothing about completeness. Rosa should open the archive's index, `files.json`, and read two fields: `files` lists what the archive holds, and `omitted_files` lists the version's files that it leaves out.

An empty `omitted_files` list does not prove she has everything either. An Artifact can keep content outside the version's files, such as data saved while people use it, and neither field shows when that content is left out.